**How to write the path to a plugin's server file**

A path such as `./sub/../x.json` never leaves the plugin folder, yet Claude Code will not read an MCP or LSP server file named that way, because any `..` segment counts against it. The form that works starts with `./`, has no `..` in it, and points at a file kept within the plugin directory, like `./servers/x.json`. This applies whether the path appears in the plugin's manifest or in its marketplace entry. Rewriting the path this way is how a maintainer clears the `path not read` error.